A mobile engineer needs a new table in the company's data system, but only a few specialists know which files to edit and which tests to configure. Brex's Data & Analytics team addressed this bottleneck with an AI data engineering agent, described in Anthropic's October 2025 article on how Brex uses Claude Code. With the agent, any engineer at Brex can complete tasks that previously required specialized knowledge, such as adding data tables with all the necessary file edits and test configurations. The effect comes from two directions, since the work goes faster and more people can do it. Sumeet Marwaha, Brex's Head of Data & Analytics, estimated it this way: "It's like a 4x speed increase across maybe 2x more people that are contributing."